**Q: Where are the EFS service accounts written down? I need them for a perimeter change review.**

Open `cms-setup/accounts.tf` in the Terraform module for Enterprise Frontier Safeguards (EFS). That file lists the service accounts, and a VPC Service Controls perimeter must allow them when a platform sets up EFS (beta, called Preview by Google Cloud) on Claude Models on Google Cloud (Google managed). The same accounts show up in two sets of setup commands: the ones that link a Google Cloud project and the ones that give access to your encryption key. Since VPC Service Controls can block setup, talk to your Anthropic account team first; your Google Cloud account team can also help.